Pausing after compaction at a token threshold in order to retain recent turns leaves those turns with thinking that no longer passes validation on Claude models with preserved thinking, such as Claude Fable 5.1. The outcome is identical when you cut earlier messages and send what follows, or when Claude goes on answering while your own code prepares a summary in the background. All three join the basic case of turns kept after a summary your code wrote. Each fails the prefix check, the Claude API's comparison of sent-back thinking blocks with the conversation that produced them. Compaction with preserved thinking is a beta feature.